A teaching assistant is preparing one container setup for a programming course, and she wants every student's environment to include Anthropic's command-line coding tool. Her question is simple: which file does she edit, and what exactly goes in it?

The file is `devcontainer.json`. Anthropic's GitHub repository anthropics/devcontainer-features provides a Dev Container Feature that installs the Claude Code CLI, and a devcontainer uses that feature once it is added under the `"features"` key:

```json
"features": {
    "ghcr.io/anthropics/devcontainer-features/claude-code:1.0": {}
}
```

The key is the full reference `ghcr.io/anthropics/devcontainer-features/claude-code:1.0`, and its value is an empty object, `{}`. She needs no separate step for Node.js, because the feature automatically depends on Node.js and installs it if it is not already present.